Claude for Manufacturing's `adapt-prior-model.md`, which describes copying an existing CAD model into a new document and changing its parameters, states that Fusion has no file-only path. The prior model therefore has to be open in the Fusion desktop app before the procedure can read it, and Claude is told to ask the user to open it. Opening the model from the hub by script is not verified on this connector, and the file says not to rely on it.